**I've replaced an MCP tunnel setup token on Helm before. What's the Docker Compose equivalent of the Secret in Claude Enterprise?**

There isn't one. On Helm, you store a new setup token ahead of time in the `tunnel-setup` Secret in the `mcp-tunnel` namespace. Docker Compose skips that storage step, and you paste the token at a prompt when you run setup from the first host's deployment directory:

```bash
(
  printf 'Setup token: '; read -rs API_TOKEN; echo
  export API_TOKEN
  docker compose run --rm -T -e API_TOKEN setup </dev/null
)
```

With either tool, an Owner creates the token for this tunnel under **Setup tokens**. A Helm install with another install name uses that name in place of `mcp-tunnel`. Research preview tunnels need release 3.0.0 or later.